`gh couldn't tell me about a pull request here` can come from `/ship` or `/steward`, the Claude Code commands that open and follow up on pull requests, both of which reach GitHub through the GitHub CLI, `gh`. The words in parentheses in the message say what failed. Running `gh pr view` in your shell shows the error from `gh` itself. One cause is a checkout with no remote on a GitHub host that `gh` is signed in to. For GitHub Enterprise, sign in to your host:

```bash
gh auth login --hostname HOST
```